On a supported model such as Claude Opus 5.6, an agentic loop may spend more tokens than its stated allowance without the Messages API cutting it off. That is expected, because the allowance is a target for Claude to pace against and is not enforced by the API. The beta feature is called a task budget, and it goes in `output_config.task_budget`, as in this Python argument:

```python
output_config={
    "effort": "high",
    "task_budget": {"type": "tokens", "total": 64000},
}
```

The enforced ceiling on generated tokens is `max_tokens`, which applies to each request separately.